**What is a "Claude Consumption Unit"?**

*Finance person here, not an engineer. This term came up for our Claude Models on Google Cloud (Anthropic managed) usage, and I need to turn it into dollars.*

It's the unit in which Anthropic reports your metered usage to Google Cloud. Each Claude Consumption Unit equals $0.01 USD, so 25,000 units come to $250.

Billing for Claude Models on Google Cloud (Anthropic managed) goes through Google Cloud Marketplace. Anthropic does the metering, passes the usage to Google Cloud in those units, and the resulting charges land on your Google Cloud bill. That bill is the one to reconcile, because no separate invoice comes from Anthropic.